Response deadlines, lawful bases and privacy rules differ materially across GDPR, state consumer privacy laws and sectoral regimes, so an analysis of a data subject request depends on which jurisdiction it assumes. Anthropic's privacy-legal plugin handles this in its dsar-response skill by taking the scope from the user's configuration. Should the controller, the data subject or the processing activity fall outside that configured jurisdiction, the skill cautions that the analysis as written may not hold.